`ant apply` is a command in Anthropic's ant CLI, a command-line tool. Anthropic announced it in its changelog on September 3, 2026, under the title "Manage agents as code with ant apply." The command was added in version 1.30.0 of the ant CLI. It exists so that agents can be described in repository files and managed as code.

```
ant apply
```